Ninety days after a paused item is closed out, Claude for Manufacturing drops its files from the private Open work page, where the plugin tracks paused RFQs and sourcing events. Closing happens when an item is quoted, declined or withdrawn, or when the buyer decides and closes an event. The line is then written as `- <reference> | <state> <close date>`, in which the first date following the reference is read as the close date, and it is moved under the heading `## Closed`.